The Virtual Method Implementation Guide in the partner-built Zoom plugin is written for Zoom Windows Meeting SDK v6.7.2.26830, and it warns that other SDK versions may have different required methods. For a developer on another version, it prescribes running two `grep` commands that list the pure virtual methods (those ending in `= 0`) in the auth and meeting service headers, then comparing the output with the guide to identify new or removed methods.

```bash
grep "= 0" SDK/x64/h/auth_service_interface.h
grep "= 0" SDK/x64/h/meeting_service_interface.h
```